**The `verdict` line in the diagnostic report**

A `verdict` line among the `cli_api_auto_mode_server_check` lines of a Claude Desktop diagnostic report means that your LLM gateway passes the model provider's Auto mode review through. A verdict is the provider's decision on one of Claude's actions. If a `no_verdict` line also appears, follow the fix for that line's reason first. After that, run the test again with each model that your users can select, because the provider also needs to run the review.